**What a Zoom debugging session should deliver**

Four things are expected from Claude after it works through a failing Zoom integration: a statement of the layer most likely to be failing, hypotheses in ranked order, a fix plan that is kept short, and steps for verification. This four-part result is laid out under the "Output" heading of debug-zoom-integration, a skill belonging to the partner-built Zoom plugin in the anthropics/knowledge-work-plugins repository.